**I have to use an API key for now. What kind lets Terraform manage `anthropic_beta_memory_store` and `anthropic_beta_vault`?**

Those are Managed Agents resources, and on the Claude API the beta Anthropic provider needs a credential for them that acts in a single workspace. Two kinds of key qualify: one scoped to a workspace, or an unscoped one with `workspace_id` set in the provider block. The second option exists from provider 0.2.0 and doesn't apply to an Admin API key. Keep the key itself out of the block, because a saved plan would hold it.

If you can move off keys later, the preferred credentials also qualify: a plain `ant auth login` at a terminal, or a Workload Identity Federation profile with the `workspace:developer` scope in a pipeline.